`ANTHROPIC_BASE_URL` is an environment variable that sets the base URL, meaning the server address for Claude API requests, of a client in the Anthropic Python SDK. It is the alternative to writing the address in code through the `base_url` argument of `Anthropic(...)`. A developer can use either route. The in-code version looks like this:

```python
from anthropic import Anthropic

client = Anthropic(base_url="http://my.test.server.example.com:8083")
```